**Inviting many people to the Claude Console at once**

A list of 30 new hires can be invited to a Claude Console organization in one pass, because the limit is 50 email addresses per entry. The Admin puts each address on its own line or places commas between them. That list goes into the text box used after clicking the "+ Invite" button on the organization's Members page. A list of 60 addresses would exceed what the box takes.